Versions 5, 5.1 and 5.2 appear together in two current Claude families, and neither version numbers nor token limits (1M context, 128K output) separate them. Access does. The family restricted to verified organizations is Claude Mythos, whose aliases begin with `claude-mythos-`. The family listed as Active without that restriction is Claude Fable, which a developer calls on the Claude API as `claude-fable-5`, `claude-fable-5-1` or `claude-fable-5-2`.